# Troubleshooting: a Microsoft 365 connector feature in Claude fails with a permission error

**Symptom.** The tenant (your organization in Microsoft Entra) has approved the Microsoft 365 connector, yet one feature fails with a permission error. For example, Claude can't list a member's teams.

**A cause to consider.** Anthropic added a permission to the connector. The feature that needs it fails until the tenant approves it. Listing teams, for instance, fails until `Team.ReadBasic.All` is approved.

**What doesn't help.**

* Reconnecting doesn't add the permission, because Microsoft shows no consent screen again once the tenant has approved the connector.
* Looking for the gap on the **Permissions** page of the **M365 MCP Server for Claude** app in the Entra admin center turns up nothing. That page lists what the tenant has already approved, so the missing permission isn't on it.

**Fix A: approve only what your tools need.** On Team and Enterprise plans, an Owner runs the permission check from Claude with **Test permissions** in the connector's details under **Organization settings > Connectors**.

**Fix B: approve everything the connector requests.** A Global Administrator opens the admin consent link for **M365 MCP Server for Claude** and accepts. `YOUR_TENANT_ID` is the Directory (tenant) ID from **Entra admin center > Overview**:

```text
https://login.microsoftonline.com/YOUR_TENANT_ID/adminconsent?client_id=07c030f6-5743-41b7-ba00-0a6e85f37c17
```

Selecting **Grant admin consent** on the app's **Permissions** page approves the same list.

**If the check won't run.** When the tenant hasn't approved the connector at all, the check in Fix A can't run. Select **Approve in Microsoft Entra**, or select **Copy link** and send it to your Microsoft administrator. This link covers both of the connector's apps, **M365 MCP Client for Claude** and **M365 MCP Server for Claude**.